**Q: How does the Brand Voice plugin's example fix a bland proposal summary?**

The enterprise proposal executive summary in before-after-examples.md, from Tribe AI's Brand Voice plugin for Claude Cowork, makes three changes. It opens with the client's own metrics rather than "we are pleased": the first line becomes "[Company] processes 2,400 leads per quarter with a 12-person sales team." Filler language is removed, so that every sentence carries information. The rewrite also states specific numeric outcomes and a clear implementation timeline, ending with "Implementation takes 3 weeks. ROI breaks even at week 6." The annotations tie these changes to the voice attributes Data-driven, Direct and Confident, in that order. The example uses a fictional B2B SaaS company, and its figures are illustrative.